Marcus, an HR business partner, is surprised when the legal team asks who a new overseas designer will report to. He had treated the reporting line as an org-chart detail to settle after the start date.

The question comes from the international-expansion skill in Anthropic's employment-legal plugin. Among the questions it has legal put to HR/Total Rewards is this one: "Who will be this person's day-to-day manager — local or remote from HQ?" The skill explains that the answer affects the employee-representation analysis and the employment agreement terms in some jurisdictions.

HR/Total Rewards input is required before an offer is made, so Marcus needs to name the manager now. The skill does not say which jurisdictions are affected. It contains no country-specific employment law and routes every country through an outside-counsel briefing.